**Q: My bot runs on the Zoom Meeting SDK for Linux and I'd like it to find out, while it's running, whether it can capture raw audio and video. What does that check look like?**

The Meeting SDK Linux guide in the partner-built Zoom plugin (anthropics/knowledge-work-plugins) handles this with a runtime capability test on the recording controller:

```cpp
// Runtime capability testing
bool test_raw_recording() {
    auto* ctrl = meeting_service->GetMeetingRecordingController();
    return ctrl && ctrl->CanStartRawRecording() == SDKERR_SUCCESS;
}
```

Two conditions must both hold. The controller returned by `meeting_service->GetMeetingRecordingController()` has to be non-null, and its `CanStartRawRecording()` method has to return `SDKERR_SUCCESS`. Raw recording, which is what enables raw data access, is treated as available only in that case.